**Redrawing Claude's syllabus map with one move**

After Claude has drawn a dependency map of a syllabus, it can redraw the map to reflect a proposed change. The user names the move, Claude produces the updated version, and any topic that loses a prerequisite lights up. This allows a reorder to be tried before anyone commits to it. An example prompt is: "Redraw the map with Money & Banking in Week 4 instead of Week 8. Show me what downstream topics lose a prereq."